Having Claude produce the prompt is one way to get started on a specific task, such as summarizing meeting notes. On May 10, 2024, Anthropic's Developer Console gained a tool for this purpose, one that helped developers guide Claude toward high-quality prompts tailored to their tasks. That tool is the prompt generator.